**Beginner question: when people say Claude "called" my function through the Claude API, how did it get to run my code?**

It didn't run it. The model executes nothing on its own. What Claude produces is a structured request naming an operation. Something else performs that operation, either your application's code or Anthropic's servers depending on the tool, and the result then flows back into the conversation.

For client-executed tools (the ones you define, plus Anthropic-schema tools like `bash` and `text_editor`), that "something else" is you. Every call becomes a round trip: Claude asks with a `tool_use` block, your code executes, you report back with a `tool_result` block, and Claude continues. Your application has to drive that loop, repeating it while `stop_reason` is `"tool_use"`.